Which accounts, clients or brands are projected to spend more or less than their budget is a question that the Windsor.ai for Social Ads plugin for Claude answers with a single command. That command sets the ad spend so far this month against the budget for each connected account, client or brand. It is called:

```
/pacing
```